Create, test, publish for review: that was the sequence as of December 16, 2026, and no request for access came before it. The testing stage allowed a maximum of 10 test users. These steps produce an app for signing in with Claude, the beta feature that lets people use their Claude account to sign up or sign in, and the app is created in the Claude Console.